**Handover memo: joining the review rotation on our Amazon Bedrock platform**

Welcome to the rotation. We serve Claude to our own customers ("end customers") through Amazon Bedrock, and some of them use Enterprise Frontier Safeguards (EFS), which keeps retained prompts and responses in customer-controlled storage. Here is what you need before your first week.

**What reaches us.** When automated review finds possible misuse in EFS traffic, it raises a Safety Case. Bedrock delivers Cases in one form, as files, and each lands in the bucket under `review-cases/`. Our alerts for new Cases come from S3 event notifications, which is the alerting route on Bedrock.

**What we do with one.** For buckets that we hold, read the flagged transcripts, investigate, and save `review-responses/CASE_ID.json` within 7 calendar days of the Case's arrival. Stick to the defined fields, because a response with other fields is dropped. If Cases go unanswered and Anthropic can't reach us, that end customer might lose access to the models that EFS covers.

**Whose requests we don't review this way.** End customers who don't use EFS have a user profile, which identifies them to Anthropic, and we create it without the attestation. They have no Bedrock project, because none is needed. Any of their requests that are retained are stored and reviewed by Amazon.

**A caution on reading.** The Bedrock platform guide links out to other EFS pages, and those were written for Claude Platform. Adjust what they say on four subjects: workspaces, setting up storage, getting Safety Cases, and alerts for new Cases. For this rotation the last two matter most. When such a page describes getting Cases, think of the files in the bucket, and when it describes alerts, think of S3 event notifications.